The hiring-screener skill belongs to Anthropic's small-business plugin, published in the GitHub repository anthropics/knowledge-work-plugins. Its fair-screening reference opens with one rule for Claude: "Score only against the rubric." The rubric here means the skills, experience and requirements stated in the job post. Nothing outside that list is allowed to enter an applicant's score.